Before reporting an odd response to Anthropic, Kwame wanted to know what a report from Claude Code would contain, because his setup passes additional request fields through the `CLAUDE_CODE_EXTRA_BODY` environment variable. Claude Code 2.1.273 (September 15, 2026) narrowed what `/bug` and `/feedback` reports took from the last API request. In that release, the reports included only the model-behavior params from that request: the model, the system prompt and the tools. Request metadata and `CLAUDE_CODE_EXTRA_BODY` fields were omitted. For Kwame on 2.1.273, running `/bug` or `/feedback` would send his system prompt and tool list from the last request, while his extra body fields stayed out of the report.